A market-research tool has Claude walk through competitors' product catalogs. The developer budgeted for the fixed cost of giving Claude a browser, yet longer sessions use far more tokens than planned. The executor returns a screen capture and a long page dump at many steps.

Those results are the missing cost. With the browser use tool (`browser_toolset_20260801`), the toolset definition adds about 6,600 input tokens with default members, and whatever the application sends back in tool results consumes tokens on top of that. Screenshots and `zoom` images are billed as image input. Text results count too, including accessibility trees (the page's structure), page text, and console or network entries. A realistic budget therefore has three lines: the definition overhead, returned images, and returned text. The developer can check the real total in each response's `usage` field.